A charger that won't charge, a charging station that keeps stopping, or a charge point that delivers no energy all raise the same question: why is it failing? In the Monta plugin for Claude, one skill handles such questions by asking Monta AI about the failing Monta charge point. That skill is named `monta-charger-troubleshooting`.